**Q: We're shipping a Zoom Video SDK app on Android, iOS, macOS and Unity. I assume the Zoom plugin for Claude expects a separate token design for each platform?**

No, it expects one. The partner-built Zoom plugin in Anthropic's knowledge-work-plugins GitHub repository includes a reference file called the Video SDK Token Contract Test Spec, stored with the video-sdk skill at `partner-built/zoom-plugin/skills/video-sdk/references/token-contract-test-spec.md`. Its stated purpose is to "Define one backend token contract and validation sequence used by Android, iOS, macOS, and Unity clients."

The token contract is the set of fields a client sends to the backend and the fields it gets back. All four client types share that contract, and they also share a single validation sequence for checking it.